A game studio is porting its quest-writing assistant from Python to Rust. In Python, an SDK helper executed Claude's lore-lookup calls and carried the conversation forward, and the engineer cannot locate the equivalent after the move.

That helper is the tool runner, a beta feature of the Claude SDKs that runs tools when Claude calls them, handles the request/response cycle and manages conversation state. It is available in the Python, TypeScript, C#, Go, Java, PHP and Ruby SDKs. The Rust SDK does not have one.

Rust code uses the manual tool-use loop instead, in which the application handles tool calls, tool results and conversation management itself. For the studio, the Rust port has to run the lore lookup when Claude calls it, send the result back and keep track of the messages.